**`.claude/settings.local.json` and git**

`.claude/settings.local.json`, the Claude Code settings file that applies only to you in one project, is meant to stay out of version control. The first time Claude Code writes the file, it adds it to your global git excludes, which keeps it out of your commits. That protection comes from Claude Code writing the file. If you create it by hand, add it to `.gitignore` yourself.